**The `MCPClient` class in the Python MCP client tutorial**

`MCPClient` holds the connection and the conversation for the Python chatbot in the Model Context Protocol (MCP) tutorial "Build an MCP client". Its state is a `Client | None` connection, an `AsyncExitStack`, a `tools` list and a `messages` list. The `messages` list keeps the conversation so that Claude can answer follow-up questions. The Anthropic client is created lazily, on first use of the `anthropic` property.

```python
class MCPClient:
    def __init__(self):
        self.client: Client | None = None
        self.exit_stack = AsyncExitStack()
        self._anthropic: Anthropic | None = None
        self.tools: list[dict] = []
        self.messages: list[dict] = []

    @property
    def anthropic(self) -> Anthropic:
        if self._anthropic is None:
            self._anthropic = Anthropic(api_key=os.getenv("ANTHROPIC_API_KEY"))
        return self._anthropic
```